"Get a meeting or webinar summary" and "Delete a meeting or webinar summary" are two Zoom API endpoints covered by the granular OAuth scopes reference in the Zoom plugin of anthropics/knowledge-work-plugins. The reference gives each endpoint three scopes. The get endpoint is paired with `meeting:read:summary`, `meeting:read:summary:admin` or `meeting:read:summary:master`. The delete endpoint is paired with `meeting:delete:summary`, `meeting:delete:summary:admin` or `meeting:delete:summary:master`.